**Q: A colleague swears she uploaded one PDF yesterday, but Claude's analytics shows more files than that. Doesn't this field count just uploads?**

It counts more than uploads. In `GET /v1/organizations/analytics/users` (Claude Enterprise plan, `read:analytics` API key), `chat_metrics.distinct_files_uploaded_count` is the number of distinct files linked to the user. That covers files she uploads and also images that Claude's tools return while it works. Files that Claude delivers to her in Chat are usually not included.

Two behaviors can push the figure up. An image or PDF uploaded to a chat while code execution and file creation is on often counts as two files, and long text pasted into Chat usually counts as one file. In date-range mode the value is approximate, with typical error under 2%.